Priya runs a small ceramics studio and sends a monthly newsletter to past students. She wishes she could describe what she wants in ordinary sentences and get help with the emails, the results and the mailing list in one conversation.

The Claude marketplace lists a plugin called MailerLite for this kind of work, under the tagline "Turn Claude into your email marketing assistant". According to the listing, connecting Claude with MailerLite gives a user an email assistant of their own. The listing says that it can be used to build email, analyze campaign performance, manage subscribers and more, all with natural language prompts.

To start, Priya opens the MailerLite page in the marketplace and chooses "Add to Claude". Her three needs match the three uses that the listing names: building the newsletter, reviewing how a campaign performed, and managing her subscribers.